Answering a weather question through a tool takes Claude Opus 5.6 two round trips, since the application supplies the tool's output in between. The opening request yields a tool call, possibly preceded by thinking. The Messages API is stateless by default, so the follow-up resends the question, the first reply's unchanged `content` and the `tool_result` blocks. Here `weather_tool` is the tool definition, `response` the first reply and `tool_results` the result list:

```python
continuation = client.messages.create(
    model="claude-opus-5-6",
    max_tokens=16000,
    thinking={"type": "adaptive", "display": "summarized"},
    tools=[weather_tool],
    messages=[
        {"role": "user", "content": "What's the weather in Lyon?"},
        {"role": "assistant", "content": response.content},
        {"role": "user", "content": tool_results},
    ],
)
for block in continuation.content:
    if block.type == "text":
        print(block.text)
```

Both trips use the Python SDK's `client.messages.create` with identical `model`, `max_tokens`, `thinking` and `tools` values.